An iPhone owner who wants Claude to look at an image quickly does not have to unlock the device or open the Claude app before starting. On iOS 18 or later, a control added to the Lock Screen can be reached without either step, and the same control can sit in Control Center. In Claude for iOS it is named "Analyze Photo with Claude", and its purpose is sending images to Claude for analysis.